Ahead of a holiday weekend, a car-rental company wants its booking agent to handle more conversations simultaneously. A developer finds `limits.max_active_sessions`, sets it to `200`, and sees no difference. The company's self-hosted Claude Managed Agents servers use `store.backend: postgres`, and that setting belongs to the other store.

Which setting limits concurrent turns depends on the backend:

- With `store.backend: memory` only, `limits.max_active_sessions` (`CMA_LIMITS__MAX_ACTIVE_SESSIONS`) is the most sessions that run a turn at once. It defaults to `64`, and `0` means no limit.
- With `store.backend: postgres` only, `scheduler.max_concurrent_turns` (`CMA_SCHEDULER__MAX_CONCURRENT_TURNS`) is the most turns that one server runs at once. It defaults to `128`, and its minimum is `1`.

The developer should change `scheduler.max_concurrent_turns` in the YAML settings file and restart the servers. A value of `0` won't remove that limit, because it is below the minimum.